**Q: Where on my disk does Claude Code actually keep my old conversations?**

Unless you have relocated it, each session's transcript is a JSONL file at this path:

```text
~/.claude/projects/<project>/<session-id>.jsonl
```

A session is a saved conversation tied to a project directory. The `<project>` folder name comes from your working directory path, with every non-alphanumeric character turned into `-`, so slashes and dots become hyphens.

Very deep paths get special handling. When the converted name is longer than 200 characters, Claude Code cuts it to 200 characters and adds a hash of the full path to the end, which keeps the folder name within filesystem limits. This layout is the default, and both the storage location and the folder name can be configured.